A reporting job at a solar-panel monitoring company is denied by S3 although its own IAM policy allows the read. The role is called `anthropic-efs-reports`.

The name is the cause. The bucket policy that the CloudFormation template creates for Enterprise Frontier Safeguards (EFS) on Claude Platform refuses every IAM role whose name begins with `anthropic-efs-`. The only exception covers roles that meet three conditions: they are in the same AWS account, they have no path, and their names begin with `anthropic-efs-<RoleDigest value>-`. `RoleDigest` is the 20-character value that makes the stack's role names its own.

Any role of the company's that needs this Amazon S3 bucket, including the role that deploys the template, must keep `anthropic-efs-` out of both its name and its path. The fix is to run the job under a role named differently, since the bucket policy must not be edited after deployment.